**The fourteen model IDs that work with Resumable Messages**

Resumable Messages is the Claude Platform beta in which a response can pause and the turn can be resumed (beta header `resumption-2026-10-08`). It supports these models, grouped by family:

- Fable: `claude-fable-5-2`, `claude-fable-5-1`, `claude-fable-5`
- Mythos: `claude-mythos-5-2`, `claude-mythos-5-1`, `claude-mythos-5`
- Opus: `claude-opus-5-6`, `claude-opus-5-5`, `claude-opus-5`, `claude-opus-4-8`
- Sonnet: `claude-sonnet-5-6`, `claude-sonnet-5-5`, `claude-sonnet-5`
- Haiku: `claude-haiku-5-5`